An amateur astronomy club has a Java service that collects telescope observation files, and a volunteer wants an AI agent to process them somewhere other than the club's aging server. His setup program must create that cloud workspace in code.

Claude Managed Agents calls this an environment. In the Java SDK's beta namespace, it is created by passing `EnvironmentCreateParams` to `client.beta().environments().create(...)`. The builder takes a name and a config, and the config is a `BetaCloudConfigParams` object:

```java
var environment = client.beta().environments().create(EnvironmentCreateParams.builder()
    .name("my-dev-env")
    .config(BetaCloudConfigParams.builder()
        .networking(BetaLimitedNetworkParams.builder()
            .allowPackageManagers(true)
            .allowMcpServers(true)
            .build())
        .build())
    .build());
```

The parameter classes come from `com.anthropic.models.beta.environments`. Creating an environment from Java suits cases where provisioning has to be programmatic. Otherwise, the recommended approach is a version-controlled definition file synced with `ant apply`.